**Wording `additionalContext` text**

`additionalContext`, the string a Claude Code hook injects into Claude's context, should be written as factual statements rather than imperative system instructions. "The deployment target is production" and "This repo uses `bun test`" both read as project information. Text framed as out-of-band system commands can trigger Claude's prompt-injection defenses, and Claude then surfaces the text to the user instead of treating it as context.